A product can look flat when only one-time sales are counted, even though its recurring base is growing. Seeing that growth changes both what a business should promote and how. Spotting it takes subscription and recurring revenue figures, which apply only where a business has revenue of that kind. For those figures, the content-strategy skill in Anthropic's Small Business plugin turns to Stripe when Claude prepares a sales brief for the owner.